`FDA-Clinical-Protocol-Template.md`, the clinical trial protocol template in the clinical-trial-protocol skill of Anthropic's anthropics/healthcare repository, opens with a Preface and a list of Resources. It instructs the writer to remove both before finalizing and distributing the clinical trial protocol. The template's section headers include formatting to generate a table of contents.